Her admin has just sent Lucía four IDs from the Claude Console and asked her to switch the security scan over to keyless sign-in. She thinks of leaving the old API key line in place as a safety net.

That would defeat the change: in the Claude Security Plugin's GitHub Action, a key takes precedence over workload identity federation, so `anthropic_api_key` must not also be passed. Lucía saves the four IDs as repository variables, adds `id-token: write` to `permissions`, and passes the variables to the action:

```yaml
      - id: claude-security
        uses: anthropics/claude-plugins-official/plugins/claude-security
        with:
          anthropic_organization_id: ${{ vars.ANTHROPIC_ORGANIZATION_ID }}
          anthropic_federation_rule_id: ${{ vars.ANTHROPIC_FEDERATION_RULE_ID }}
          anthropic_service_account_id: ${{ vars.ANTHROPIC_SERVICE_ACCOUNT_ID }}
          anthropic_workspace_id: ${{ vars.ANTHROPIC_WORKSPACE_ID }}
```

The four inputs name the organization, the federation rule, the service account and the workspace. She deletes the key line and keeps the action's other inputs.